**Coming from Claude Platform on AWS: on Claude Models on Google Cloud (Anthropic managed), can I grant an IAM role on just my staging workspace?**

No, the model is different from AWS. On Claude Models on Google Cloud (Anthropic managed), you grant IAM roles on the Google Cloud project, and a role then applies to every workspace in that project. Someone with access for staging also has it for a production workspace in the same project.

The way a request selects its workspace differs as well: it names the workspace in the base URL, whereas Claude Platform on AWS uses the `anthropic-workspace-id` header. Workspaces within one project still keep resources apart, but they don't limit who can read, use, or manage those resources.